`/v1/data` and `/v1/data/` are different `path_prefixes` entries on a Claude Tag Bundle credential. The first matches every path that starts with that text, so `/v1/data-2` is included. The second matches paths under `/v1/data/` and excludes `/v1/data` itself. This holds for credentials added with the Claude Tag API, a beta that only Claude Enterprise organizations can use. Prefixes are no substitute for the service's own permissions, so restrict the secret at the service as well.